**The `anthropic-version` header on Retrieve API Key**

`anthropic-version` is a request header accepted by Retrieve API Key, the endpoint in Anthropic's Admin API that looks up one API key in an organization by its ID. The header takes a string and is optional for this endpoint. Anthropic's example request includes it with this value:

```
anthropic-version: 2026-10-21
```

The call also needs an Admin API key for authentication.